**Delete Skill Version on Microsoft Foundry**

Delete Skill Version on Microsoft Foundry deletes one version of a Claude skill through a host named after the Foundry resource, `$ANTHROPIC_FOUNDRY_RESOURCE.services.ai.azure.com`. The path begins with `/anthropic` before `/v1/skills`. Authentication uses the `api-key` header, which holds the Foundry API key, and the request also sends `anthropic-version: 2026-10-21`.

```bash
curl https://$ANTHROPIC_FOUNDRY_RESOURCE.services.ai.azure.com/anthropic/v1/skills/$SKILL_ID/versions/$VERSION \
    -X DELETE \
    -H 'anthropic-version: 2026-10-21' \
    -H "api-key: $ANTHROPIC_FOUNDRY_API_KEY"
```